**Why a connected Square account adds no 1099-NEC payees**

An owner with Square connected might expect it to supply contractor names at year end, but the connector has none to give. Contractor pay is held in Square Payroll, beyond the connector's reach; the payouts Square makes land in the business's own bank; and no payments to external parties are exposed. So that the gap is visible, Claude is told to mention Square by name in the output's Sources section and say that it added nothing to the 1099-NEC list. That account of Square and the instruction belong to tax-season-organizer, part of Anthropic's Small Business plugin.